# How to give an agent MCP access with a workload authorization grant

Workload authorization grants, a beta feature of self-hosted Claude Managed Agents, let your server obtain an OAuth access token for each agent. The server signs a short-lived JWT that identifies the agent and trades it at the authorization server that protects an MCP server. After the operator has set up the server, the agent's developer completes four steps for every agent that calls that MCP server.

**1. Declare the MCP server.** Put the declaration on the agent rather than on the session. Include the toolset and the exact URL, and leave out the `auth` field.

**2. Get the agent allowed.** The authorization server has to allow the agent's ID for this MCP server and scope. It also has to allow the ID of each subagent that calls the MCP server.

**3. Create a vault and add a `wag` credential.** Here `$ANTHROPIC_BASE_URL` points at your own server:

```bash
curl -sS --fail-with-body "$ANTHROPIC_BASE_URL/v1/vaults/vlt_011CZkZDLs7fYzm3hXhGLUvx/credentials" \
  -H "x-api-key: $ANTHROPIC_API_KEY" \
  -H "anthropic-version: 2026-10-21" \
  -H "anthropic-beta: managed-agents-2026-04-01,self-hosted-2026-12-01" \
  -H "content-type: application/json" \
  -d '{
    "display_name": "Tickets",
    "auth": {
      "type": "wag",
      "mcp_server_url": "https://mcp.example.com/tickets",
      "scope": "tickets:read"
    }
  }'
```

A deployment with single sign-on sends `Authorization: Bearer <token>` in place of `x-api-key`. Of the requests in this procedure, this is the only one that needs the `self-hosted-2026-12-01` beta.

**4. Check the response.** Confirm that the scope, and any tenant that you sent, came back with a value.